# Reference: the tools that Reclaim.ai provides to Claude

Reclaim.ai appears in the Claude marketplace as "Advanced scheduling for personal and work calendars," and its listing says that it helps users plan, protect and optimize a schedule from within Claude. The listing names 24 tools in one alphabetical list. Sorted by what their names refer to, they fall into three groups of eight.

| Group | Tool names |
|---|---|
| Calendar events and changes | `add_event`, `cancel_event`, `reschedule_event`, `change_rsvp`, `get_event_details`, `add_video_conference`, `get_pending_changes`, `apply_changes` |
| Tasks | `create_reclaim_task`, `delete_reclaim_task`, `search_reclaim_tasks`, `get_at_risk_tasks`, `get_suggested_tasks`, `start_task`, `stop_task`, `log_task` |
| Scheduling and lookup | `find_open_time`, `suggested_times`, `get_schedule`, `focus_stats`, `get_user_preferences`, `get_org_relationships`, `search_contacts`, `get_zoom_meeting_summary` |

Several patterns in the names help with recall. Eight tools begin with `get_`: `get_at_risk_tasks`, `get_event_details`, `get_org_relationships`, `get_pending_changes`, `get_schedule`, `get_suggested_tasks`, `get_user_preferences` and `get_zoom_meeting_summary`. Three carry the product's own name, which are `create_reclaim_task`, `delete_reclaim_task` and `search_reclaim_tasks`. Two start with `add_`, namely `add_event` and `add_video_conference`, and two start with `search_`, namely `search_contacts` and `search_reclaim_tasks`.

A pair of similar names is easy to confuse. The tool `suggested_times` refers to times and has no `get_` prefix, while `get_suggested_tasks` refers to tasks and does have one. The name `get_zoom_meeting_summary` is the only one of the 24 that mentions another product.